Deepgram receives raw audio bytes, not a link, in the Claude Cookbook's April 10, 2024 Python notebook for transcribing a recording and generating interview questions with Claude. The notebook downloads the file at `AUDIO_FILE_URL` on its own and proceeds only when the HTTP status is 200. Otherwise `main()` prints "Failed to download audio file" and exits early.

```python
response = requests.get(AUDIO_FILE_URL, timeout=60)
if response.status_code == 200:
    buffer_data = response.content
else:
    print("Failed to download audio file")
    return

payload: FileSource = {"buffer": buffer_data}
```

After a successful download, the bytes go under the `"buffer"` key of a payload typed as Deepgram's `FileSource`.